Two kinds of Claude project can justify starting a cost search low on the grid of model tiers and effort levels. One has nothing to migrate, because its model is current-generation and its prompt is tuned, so the job is only trimming. The other can pay for just a cell or two (a cell being one model at one effort level) and also has a round-0 diagnostic reading of "exception class"; it goes directly to the same-tier successor at low effort. These are the defensible cases of bottom entry.